Eligible, but with restrictions for Covered Models: that is how one Claude Platform feature stands with respect to zero data retention (ZDR). The feature shows people how Claude reached an answer by streaming a summary of its thinking ahead of the reply. It is named streaming thinking summaries, and a request uses it by setting `display` to `"summarized"` inside `thinking`.